`--limit` and `--max-items` are easy to confuse in the Anthropic CLI (`ant`), because both take a count on list commands. `--limit` is the server page size. List endpoints auto-paginate, so that value leaves the overall count open. The global `--max-items` flag caps the total number of results. At a terminal, add `--format json` to a list, because the interactive `explore` view that opens otherwise ignores `--max-items`.

```sh
ant beta:agents list --max-items 10 --format json
```